**I'm adding tool search to an agent that lists its offline tools as deferred from turn one. Anything to change?**

Yes, those offline entries have to come out of the initial array for new conversations. Once the tool search tool is in a Claude API request, search can find a deferred tool and call it, so `defer_loading: true` does not keep an unavailable tool out of reach. Leave such a tool out of `tools` until the turn it becomes available. Then append it with `defer_loading: true` and announce it with a `tool_addition` block in an appended `role: "system"` message (beta `mid-conversation-tool-changes-2026-07-01`). On models with preserved thinking, like Claude Fable 5.2, that append leaves earlier thinking blocks valid. Conversations already running keep the `tools` of their last successful request.